Two setup steps come before the worker in a custom sandbox image for a self-hosted Claude Managed Agents server: pointing tools at the egress gateway, if one exists, and cloning the session's repositories. The start command chains them as `cma-with-egress cma-with-repositories ant beta:worker run ...`. Both scripts always have to be in the image and executable. You omit the prefix in one case only, which is when the image runs a script that already starts the worker that way: the archive's `kubernetes/sandbox/worker.sh`.